A piano-lesson app's practice coach forgets which pieces a student struggled with last week, so a Go developer has been pasting a text file of notes into every new run. The mobile backend team, on Java, is about to copy the same trick.

Memory stores are one of the three resources that the SDK supports for Claude Managed Agents on Amazon Bedrock (beta), next to agents and sessions. The Go developer reaches them at `client.Beta.Bedrock.MemoryStores`, and the Java team uses `client.beta().bedrock().memoryStores()`.

The other SDK languages spell the path their own way:

- Python: `client.beta.memory_stores`
- TypeScript: `client.beta.memoryStores`
- C#: `client.Beta.MemoryStores`
- PHP: `$client->beta->memoryStores`

Only Python writes the name with an underscore, and only Go and Java add a Bedrock step. On Amazon Bedrock these names apply even when another Claude Managed Agents guide shows different ones.